ACV, the vehicle value figure used in the total loss test of step 9.5 of the fictional Acme Insurance manual (desk_agent eval, Anthropic's claude-cookbooks), has three parts. It starts with the market valuation, adds unscheduled aftermarket equipment with receipts up to at most $1,000, and subtracts 50% of the estimated cost of prior unrepaired damage. The step warns that prior damage is already inside ACV, so it must not be subtracted a second time.